The session, agent, and environment ID headers of self-hosted Claude Managed Agents accompany model calls only when the Claude API is the inference provider, the service that answers those calls. Up to three are attached per call, each holding an ID that your server generated: `anthropic-managed-agents-session-id`, `anthropic-managed-agents-agent-id`, and `anthropic-managed-agents-environment-id`. There is no setting that disables them. When `ANTHROPIC_BASE_URL` points to a proxy or a gateway, that is where they arrive. With any other inference provider, they are never sent.